The canva-brand-kit-review skill reviews a Canva Brand Kit and maps four kinds of elements: approved logos, color roles, typography and reusable assets. It is included in Canva Design Skills - Automations.app, a Claude marketplace plugin made by Automations.app, whose twelve independent Canva design workflows list brand kits among the areas they cover.